# Design note: monitoring customer-owned storage with three signals

**Context.** We receive `external_storage.failed` and `external_storage.recovered` through organization webhooks, a Claude API beta. Both come from Anthropic's daily check of our customer-owned storage buckets, and either one can be missed. A bucket's `status.healthy` field in the Admin API records its latest check verdict.

**Signal 1: the webhook receiver.** It runs at an HTTPS address on port 443 with a public domain name, because an IP address isn't accepted as an endpoint `url`. No other enabled organization webhook endpoint of ours may have the same URL. The receiver must not assume that events alternate. Two failure events in a row are possible, and so is a recovery event that no failure event preceded.

**Signal 2: an object watcher.** While we send requests, it confirms that objects arrive in the bucket. It covers two gaps:

- Writes that stop and resume between two checks. Both events might be absent, and `status.healthy` doesn't change.
- A failure limited to the IAM roles for Transcripts and Safety Cases. The check can pass anyway, so we might see no event and no status change. The watcher looks for those objects specifically.

**Signal 3: a scheduled catch-up.** At a regular interval, a job reviews bucket status. It also runs when we first add storage events to an endpoint, because a bucket that failed earlier shows `status.healthy` as `false` but might never produce `external_storage.failed` for us.

**Impact lookup.** Alerts should name workspaces, which the event omits. The job lists workspaces with `include_default=true` and the `anthropic-beta: efs-2026-10-01` header, then matches the bucket's ID against the `external_storage_id` fields under `inference_data_privacy`.